The training room at a community college has twelve desktops whose operating-system accounts are called things like `student07`. The lab technician sees those login names on her telemetry dashboard and would find the room name more useful. She has been renaming them with a rule in her collector.

Claude Desktop on 3P (third-party deployments) always sends `process.owner`, the OS login name, to your OpenTelemetry collector, which is why the names appear. The value can be replaced at the app instead. The managed-configuration key `otlpResourceAttributes`, available since version 1.5354.0, attaches attributes to every span, metric and log, and setting `process.owner` there replaces the login name:

```json
{
  "otlpResourceAttributes": { "process.owner": "training-room-b" }
}
```

With this deployed to the lab machines, `process.owner` is still sent, but it carries `training-room-b`, and the technician can retire her renaming rule.